**Screen reader mode and the Apple Terminal bell**

Screen reader mode changes how Claude Code's `/terminal-setup` command treats the bell in Apple Terminal. Ordinarily the command turns off the profile's audible bell, but in screen reader mode it leaves the bell setting unchanged so that the terminal bell stays audible. If an earlier run already turned the bell off, turn it back on under Settings → Profiles → Advanced → "Audible bell".